Anthropic Interviewer responses may be combined with summaries of the participant's Claude usage data. Those summaries are aggregated and privacy-preserving, and the analysis relies on automated techniques that group related responses together. Anthropic does this to better understand how the perspectives people share relate to the ways people use Claude. The practice applies to sessions of this research survey tool, offered on consumer products such as Claude Free, Pro, and Max, that were completed on or after September 29, 2026.